**Q: I'm writing up a loss-making company with Anthropic's initiating-coverage skill. I assume cash burn goes under financial risks and currency goes under macro?**

Both placements are right. Task 1 (Company Research) of the initiating-coverage skill in Anthropic's financial-services repository lists four financial risks: profitability timeline, funding requirements, debt levels and covenants, and cash burn rate. Cash burn rate applies if the company is unprofitable, which fits a loss-making business.

Foreign exchange exposure is one of four macroeconomic risks listed. The others are economic sensitivity (whether the business is cyclical or defensive), interest rate sensitivity, and geopolitical factors.